A warehouse-slotting planner has one Stop button. An operator pressed it while the agent was waiting on guidance from a second model, expecting only that wait to end. All work stopped, and the guidance never arrived.

That is the defined behavior in Claude Managed Agents (beta). The second model is an advisor, which the primary thread consults in a separate thread named `anthropic.advisor`. The button sent a session-level `user.interrupt`, meaning one with no `session_thread_id`. During a consultation, such an interrupt halts the whole session as usual: every thread stops, including the primary, and the advisor thread is terminated with no advice delivered.

If Stop is meant to halt everything, the developer should keep it and stop waiting for the advice afterward. To drop only the consultation, the client sends `user.interrupt` with the advisor thread's `session_thread_id`, and the agent continues its turn after a generic notice.